Opening an attached file by hand, from the path in its `ref` field, is how artifacts get inspected when a hill-climbing eval's report has no rendering. Both the person reviewing the Claude app and the analyzer that proposes changes work this way. The report itself only links the trace files and shows neither attachments, whether input or output, nor rendered fenced blocks. That describes the lite report of the claude-api skill, in contrast to its full viewer.